Unlike the connect token, which goes into a new timestamped Secret, a Claude Enterprise MCP tunnel's setup token on Helm reuses one fixed name. So when setup created the install's certificate authority and an Owner provides a setup token for the correct tunnel, the old Secret is deleted and a new one is created:

```bash
kubectl -n mcp-tunnel delete secret tunnel-setup --ignore-not-found
(
  printf 'Setup token: '; read -rs TOKEN; echo
  [ -n "$TOKEN" ] && printf %s "$TOKEN" |
    kubectl -n mcp-tunnel create secret generic tunnel-setup \
      --from-file=setup-token=/dev/stdin
)
```

Another install name takes the place of `mcp-tunnel`, and research preview tunnels require release 3.0.0 or newer. The fixed name is `tunnel-setup`, confirmed by `secret/tunnel-setup created`.